**`github_repository`, `bash` and `create_pull_request`: the pull request sequence**

`github_repository`, `bash` and `create_pull_request` each handle one step when an agent in Claude Managed Agents opens a pull request:

1. The agent edits files inside the `github_repository` mount.
2. It pushes the branch with the `bash` tool.
3. It calls `create_pull_request`, a tool of the GitHub MCP server.

The third step is why the GitHub MCP server must be declared on the agent. A `github_repository` mount is filesystem-only and has no way to open a PR.